An existing Claude call that sets `stream`, uses the wait tool or puts `status` on a `tool_result` cannot be batched in that form. The same goes for a call that sets `speed`, `fallbacks` or `max_tokens: 0`. The wait tool and `tool_result` `status` together make up async tools, which batch requests can't use. Most other Messages API features carry over, vision, tools and caching among them. These rules define what the Message Batches API accepts for asynchronous processing.